**Nudging Claude during a tool loop while keeping its reasoning valid**

An agent may need to remind Claude of something right after tools return. The safe approach on the Claude API only appends, and old reminders stay in the transcript, since deleting one edits the history that preserved `thinking` blocks are verified against. A client that lacks the beta adds a text block following the `tool_result` blocks and leaves it there. One that has it follows the tool results with a system message marked `clear_at: "next_user_message"`, which scopes it to the turn. Claude Sonnet 5.5 carries a restriction on both: do not send one after every tool result.